The versioned agent config is where Claude Managed Agents looks for an agent's model and system prompt. Those two settings sit alongside the agent's tools and skills, so a single reusable config holds all four. The sandbox is not part of it: a separate environment config describes that. Anthropic, which hosts the product, runs the agent loop for the agent that the config defines.